**Glossary: the parts of a Claude Fable 5.1 tool loop on the Claude API**

**Custom tool.** An entry in the request's `tools` list, described by `name`, `description` and `input_schema`. A `read_file` tool, for instance, uses the schema `{"type": "object", "properties": {"path": {"type": "string"}}, "required": ["path"]}`.

**Tool result.** The block that a client returns for one tool call, tied to the call by `tool_use_id`.

**Error result.** The tool result for a call that failed. Failure does not excuse the client from replying. In Python, where `block` is the model's `tool_use` block and `path` is the file it asked for, a missing file is reported as `{"type": "tool_result", "tool_use_id": block.id, "content": f"File not found: {path}", "is_error": True}`.

**Batching nudge.** A one-sentence reminder, often stored in a constant such as `BATCH_NUDGE`, asking Claude Fable 5.1 to request all independent items in one response.

**Turn-scoped system message (beta).** An entry in `messages` shaped like `{"role": "system", "content": "...", "clear_at": "next_user_message"}`. It requires the beta header `mid-conversation-system-clear-at-2026-08-21`, and the API clears it once a later user message exists.

**Cleared message.** A turn-scoped message that a later user message has retired. It keeps its place in the array, the model no longer sees it, and it adds no input tokens. Clients leave it exactly as it is.

**Iteration.** One tool-calling pass of the loop. With the beta, it extends the history by three messages in a fixed order: the assistant turn as returned, then `{"role": "user", "content": tool_results}` with nothing but the results, then `{"role": "system", "content": BATCH_NUDGE, "clear_at": "next_user_message"}`.